**The cim-builder skill: purpose and workflow**

A Confidential Information Memorandum (CIM) is a document prepared in a sell-side mergers and acquisitions (M&A) process, where the work is done on behalf of the seller. Anthropic's GitHub repository anthropics/financial-services contains an Investment Banking plugin, and that plugin includes a skill named cim-builder that structures and drafts CIMs. The skill takes information about a company and organizes it into a professional, investor-ready document with consistent formatting and narrative flow. The same plugin lists a command for drafting a CIM:

```
/cim [company]
```

Three situations call for cim-builder: preparing sell-side materials, drafting a CIM, and organizing company data for a sale process. Its trigger phrases are "CIM", "confidential information memorandum", "offering memorandum", "info memo", "draft CIM" and "sell-side materials".

Work under the skill proceeds in four steps. Claude first gathers source materials by asking which inputs are available. It then applies the standard CIM structure, a table of contents that runs from an Executive Summary to an Appendix. Drafting comes third and follows the skill's guidelines on tone, narrative, data, visuals, length and confidentiality. The fourth step produces the output.

That output has two parts. The memorandum itself is a Word document (.docx) with professional formatting, and its charts and exhibits are embedded in the document. Detailed financials are also delivered in a separate Excel appendix.